Farah, a new hire on a data team, has fetched one of the team's environments from the Claude API and wants to tell whether it is a cloud one. She reads the top-level `type`, sees `"environment"`, and learns nothing from it.

The answer is one level down, in `config`. In the example response of the beta Get Environment endpoint (`GET /v1/environments/{environment_id}`), the cloud environment's `config` object has three members: `"type": "cloud"`, a `networking` object and a `packages` object. Shortened to the type markers, it looks like this:

```json
"config": {
  "networking": { "type": "limited" },
  "packages": { "type": "packages" },
  "type": "cloud"
}
```

Farah reads `config.type` for the kind, then opens `config.networking` for network settings and `config.packages` for package lists.